`CLAUDE.md` and other project instruction files are included in Claude Compliance API local session transcripts, which cover sessions on users' machines for Claude Enterprise organizations. Their contents show up as ordinary user-role content. Skill content is included under one condition: the client must send it as message content. When it does appear, nothing distinguishes it from other user text.